Suppose an application needs Claude to see what a directory holds, read only certain lines of a long file, swap one piece of text for another, add text at a chosen line number, or start a brand-new file. All of these needs are met by a single built-in Claude capability, the Text Editor Tool. Claude knows how to ask for each operation, but the application must implement the code that carries out the viewing, replacing, inserting and creating on the file system.